A computer that dropped into idle sleep while Claude worked in the Code tab was the problem Claude Desktop addressed on 2026-09-04. Version v1.46388.1 provided controls in two places. For a single session, the session menu got "Keep computer awake for this session". Under Settings > Claude Code, users found "Keep computer awake while Claude works" and the option "Keep awake on battery power". After a long task, a notice appeared one time. The release called this feature keep-awake.